**Q: When is batch the better call for Zoom Scribe?**

Three situations point to it, per the Scribe skill in the partner-built Zoom plugin in `anthropics/knowledge-work-plugins`. The first is volume: many files must be processed. The second is timing: transcripts can arrive later, which suits a mode that submits work through `POST /jobs` and returns results asynchronously. The third is architecture: a storage-centric workflow fits better than direct upload. The alternative is fast mode, which uses `POST /transcribe`, answers immediately with synchronous JSON, and is listed as best for one short file.